An application on Claude Haiku 4.5 could first ask for responses guaranteed to match a schema on December 4, 2025. On January 29, 2026, that capability left beta on the Claude API for Haiku 4.5 along with Claude Sonnet 4.5 and Claude Opus 4.5, while remaining in beta on Amazon Bedrock and Microsoft Foundry. Developers received a simpler integration path, improved grammar compilation latency, and wider schema support. The feature's name is structured outputs.